Calling plans and plan information are retrieved from two different Zoom Phone API endpoints. A list of calling plans comes from `GET /phone/calling_plans`, whose operation ID is `listCallingPlans`. Plan information comes from `GET /phone/plans`, whose operation ID is `listPhonePlans`. These two GET requests, as shown in the endpoint inventory of the Zoom plugin in Anthropic's knowledge-work-plugins repository, make up the whole of the Phone Plans tag.